**Self-test: operating the Files API on self-hosted Claude Managed Agents**

These questions cover the Files API preview on a self-hosted server, where the file store is a bucket or, for servers on one host, a directory.

1. A proxy caps bodies at 100 MB and ends requests after 30 minutes. Is it ready for `POST /v1/files`?
2. The same proxy closes idle connections after 10 minutes. Is that enough?
3. Sam has the `developer` role and Lee has the `user` role. Whose rule for file access is broader?
4. Two servers change stores. One leaves a bucket and the other leaves a directory. What happens to the older files on each?
5. Older files return `500` after a move away from a directory. What restores them?

**Answers**

1. No, it fails on both counts. Uploads can be large and slow, so the proxy must accept a 500 MB body and let a request last 50 minutes.
2. No. The idle timeout has to be set above 10 minutes.
3. Neither. One rule applies to both roles: a person reaches their own uploads plus the files of sessions that they can read, and nothing more. Sam and Lee may see different files, but only because their uploads and readable sessions differ.
4. The first server can still read its earlier bucket, provided that it has access to it. On the second server, files in the earlier directory fail with a `500` error, and they keep failing while the new store is in place.
5. Changing the server's store back to the earlier directory.